**Q: Fun idea: I want to pipe a live camera feed to my agent over MCP's `events/stream`. It's a stream, so that should work?**

The name is misleading for that purpose. SEP-3415, the Model Context Protocol (MCP) Events extension proposal created 2026-10-05, puts multimedia and high-throughput streams out of scope. Streaming media has fundamentally different transport, framing and backpressure requirements. The extension is designed for event rates at human and automation scale, such as a Slack message, a GitHub push or a PagerDuty incident, and that limit keeps the SDK surface tractable. `events/stream` is a long-lived request that delivers such events as notifications. A media primitive for MCP would be a separate proposal.